**The `zoom-meeting-sdk-react-native` Skill: Purpose and Place**

Anthropic's GitHub repository anthropics/knowledge-work-plugins contains a partner-built Zoom plugin for Claude, intended for planning, building and debugging Zoom integrations. One of its skills, `zoom-meeting-sdk-react-native`, applies when a developer embeds Zoom meetings in a React Native iOS or Android app with the package `@zoom/meetingsdk-react-native`. Its scope is JWT auth, the flows for joining and starting meetings, platform setup, and troubleshooting of the native bridge.

The front matter of the skill's `SKILL.md` marks it as not user-invocable and lists six trigger phrases:

```yaml
name: zoom-meeting-sdk-react-native
user-invocable: false
triggers:
  - react native meeting sdk
  - zoom react native
  - meetingsdk-react-native
  - join meeting in react native
  - start meeting with zak
  - zoom mobile sdk wrapper
```

The word "wrapper" in the last trigger matches the architecture that the skill describes. The Zoom Meeting SDK for React Native is made of a JS wrapper, a native bridge, and the iOS/Android SDK layers. The skill treats this structure in `concepts/architecture.md`.

Some questions reach beyond React Native, and for those the skill names three related skills. The parent hub for the Meeting SDK is `zoom-meeting-sdk`. Auth flow and token management belong to `zoom-oauth`. Architecture decisions that span several Zoom products go to `zoom-general`.